**Creating a bundle in Claude Tag**

Bundles, the named sets of connectors, repositories, allowed domains, plugins, and instructions in Claude Tag, are created on the **Bundles** tab under **Claude's access** at `claude.ai/admin-settings/claude-tag`. An Owner or a Claude Tag admin does this. After creating a bundle, that person adds the places where it applies, which can be all of Slack, a workspace, or a channel.